`zoom-general`, the cross-product routing skill in the partner-built Zoom plugin for Claude, sets an order of preference among its MCP availability notes. If a request is specific to one Zoom product and MCP coverage exists for it, the request should go to that MCP product surface first. If not, the REST or SDK skills are used for a deterministic implementation. The plugin is published in the `anthropics/knowledge-work-plugins` repository.